An automation script that Kenji runs for a fintech team came back with HTTP 403 while disabling a workload identity federation rule for a workspace. The log recorded only the status number, which left him without the specific error.

Kenji's script calls the Claude API's beta Remove Federation Rule Workspace endpoint, `DELETE /v1/organizations/federation_rules/{federation_rule_id}/workspaces/{workspace_id}`. This endpoint has one listed error code, `sandbox_egress_restricted`, which comes with HTTP status 403. The code appears in the response body as the value of `error.details.error_code`.

The endpoint, like any method, can also return the API's general HTTP errors, so Kenji should read the body before deciding what he received. He changes the script to log `error.details.error_code` next to the status and to check whether it equals `sandbox_egress_restricted`. The call itself needs an `org:admin` OAuth access token and does not accept Admin API keys.